**Annotated changelog: reading February 5, 2026 for what applied to which Claude model**

Several Claude API changes shipped on February 5, 2026, and each had a different reach. The table sorts four of them.

| Change | Reach on that date | Condition |
|---|---|---|
| Fine-grained tool streaming | Any model, any platform | Beta header no longer required |
| Effort parameter | Added Claude Opus 4.6 | Beta header no longer required |
| 1M token context window | Claude Opus 4.6 added to Claude Sonnet 4.5 and Claude Sonnet 4 | Beta; long context pricing above 200k input tokens |
| US-only inference | Models released after February 1, 2026 | 1.1x pricing |

*Widest reach.* Fine-grained tool streaming had no model or platform limit on its header change. Other tools followed on February 17, 2026, when the memory tool, tool use examples, code execution, web fetch and web search no longer needed a beta header.

*Reach by model generation.* Effort controls token usage by balancing response thoroughness against efficiency. First offered in beta for Claude Opus 4.5 on November 24, 2025, it now replaced `budget_tokens` as the control for thinking depth on new models.

*Reach by named list.* The 1M window was a beta covering three named models. A 150k-token request stayed below the long context pricing threshold, while a 300k-token request exceeded it.

*Reach by release date.* Data residency controls let a developer state where model inference runs, using the `inference_geo` parameter. The US-only option was tied to a model's release date. Claude Opus 4.6, launched February 5, 2026, fell after the February 1 cutoff, and Claude Opus 4.5, launched November 24, 2025, fell before it.